# Risk register: residual access under workload authorization grants

This register lists access that can outlast a cleanup in self-hosted Claude Managed Agents when agents reach MCP servers through workload authorization grants (beta). A grant is a short-lived JWT that the server signs for an agent and trades at an authorization server for an OAuth access token.

**Risk 1: a session runs on an earlier decision.**
The servers reuse a session's token until it nears expiry, with one hour as the upper limit. A rule changed at the authorization server can go unnoticed by that session in the meantime. Revocation doesn't close the gap for certain, because an issued token can work until it expires.

**Risk 2: the author keeps a route in.**
The procedure for stopping access targets one agent and its subagents. The person who wrote the agent is untouched and can turn to other agents that the authorization server allows. Treat concern about a person as a separate matter from concern about an agent.

**Risk 3: the signing key escapes.**
Whoever holds the key can sign as any agent, and a leaked key works until every authorization server drops it. Response: follow each leak rule of the issuer setup at once, remembering that authorization servers are among the receivers. Then have each authorization server revoke your agents' tokens. Residual exposure: those revoked tokens can still be accepted until they expire.

**Risk 4: the previous secret survives a migration.**
A `wag` credential often replaces an older vault credential for the same MCP server. Archiving the older one can leave its secret stored. Response: once nothing uses that secret, revoke it where it was issued, and delete its credential.